**Extra data in the transcript header, extra inputs beside the prompt**

Free-form details about an eval case can be surfaced in the header of its transcript while hill-climbing a Claude-powered app (`/claude-api hillclimb`). Any dict works, placed on the case's `results.jsonl` row under `meta`. Images, files and URLs go next to the prompt through a different key, a list of objects that each give a `kind` (`"image"`, `"file"` or `"url"`), a `ref` and optionally an `alt`. That list is `attachments`. Both keys may be omitted.